**The `parent_organization_centralized_management_*` activity types**

`parent_organization_centralized_management_enrolled` and `parent_organization_centralized_management_unenrolled` in Anthropic's Compliance API feed (`GET /v1/compliance/activities`) record a parent organization being enrolled in or unenrolled from Centralized Management. `parent_organization_centralized_management_setup_updated` means that the setup changed: it was started or abandoned, its proposed administrators changed, its remaining organizations were force approved, or it completed. `parent_organization_centralized_management_organization_updated` means that an organization's approval of its parent's setup changed, or that its administrators were reminded to approve.